Invoices arrive as messy text, and Gabriel's Model Context Protocol (MCP) server asks the client's model to pull out the vendor and total. He wants structured fields back instead of a chatty paragraph that he has to clean up.

SEP-1577, an MCP proposal created on 2025-09-30, added `toolChoice` to `sampling/createMessage`, the request through which a server samples the client's model. Its `mode` has three values, meant to allow the common structured-outputs use case:

```typescript
interface ToolChoice {
  mode?: "auto" | "required" | "none";
}
```

Gabriel can define a tool whose JSON schema describes the invoice fields, pass it in `tools`, and set `toolChoice.mode` to `"required"`. The request MUST throw an error if the client lacks `clientCapabilities.sampling.tools`. For authoritative rules he should read the current MCP specification, because SEP-1577 is a historical record.